Kenji's remote MCP server for a calendar service sits behind OAuth sign-in. To test it, he has been copying tokens around by hand, which tells him nothing about the real sign-in sequence or about what happens when a client must authorize again partway through its work.

The MCP Inspector, the reference tool for debugging MCP servers, handles authorization across the whole OAuth flow, end to end. That coverage includes mid-session re-authorization and loopback callbacks. He can point it at the server like this:

```bash
npx @modelcontextprotocol/inspector --server-url https://api.example.com/mcp --transport http
```

The web, CLI and TUI clients share the same OAuth state on disk, while the OAuth flags are defined by each client. OAuth tokens and client secrets are stored in the OS keychain when there is one; otherwise they land in `~/.mcp-inspector/secrets.json`, unencrypted unless he supplies a key.